**With the triage-nda skill in Anthropic's Legal plugin, every NDA still goes to a reviewer and takes a few days regardless of its color rating, right?**

No, routing and timing depend on the classification. Step 6 of the skill, Routing Suggestion, gives a recommended action and a typical timeline for each. A GREEN NDA is approved and routed for signature per delegation of authority, typically the same day. A YELLOW NDA is sent to a designated reviewer with the specific issues flagged, typically taking 1-2 business days. For a RED NDA, the recommended action is to engage counsel for full review and prepare a counterproposal or standard form, typically over 3-5 business days. The skill also states that it does not provide legal advice and that qualified legal professionals should review its analysis before it is relied upon.